**Decision guide: which attachment `kind` for an eval artifact?**

In the Claude API eval hill-climbing workflow, the eval runner describes each artifact with a `kind` and a `ref` path, and the full report viewer picks its display from the `kind`. Choose according to what the app consumed or produced.

- **A picture or vector drawing:** `image` or `svg`. Both appear inline.
- **A generated web page:** `html`. It loads in a sandboxed, scrollable iframe.
- **A PDF:** `pdf`. The browser's native viewer displays it.
- **Structured data or plain text:** `json` or `text`. Either is shown in a `<pre>` element.
- **Any other format, such as docx or pptx:** `file`. The reviewer gets a download chip.

The rendered kinds each come with a Hide/Show toggle.

*Is an attachment needed at all?* If the model returns HTML, SVG or JSON inside its reply as a fenced ` ```html `, ` ```svg ` or ` ```json ` block, the full viewer already offers a "> Render" toggle on that block in the assistant turn's `content`, with no extra runner code.

*Is the file large?* Size affects delivery too. The cutoff is about 2 MB: smaller files are inlined into `report.html`, and larger ones are left as download links so the report stays a manageable size.

*Does the flow need a display that none of these provide?* Extend the viewer. Modify the `ArtifactView` component in `report/frontend/atoms.jsx`, then rebuild with `frontend/scripts/build.sh`. Those frontend sources are not extracted along with the claude-api skill.